`query_model.train` performs the fine-tuning step for an SCVI query model, the model built from a pre-trained reference in scArches (single-cell architecture surgery) mapping. The scArches reference in the scvi-tools skill of Anthropic's bio-research plugin calls it with `max_epochs=200` and a `weight_decay` of `0.0` inside `plan_kwargs`, which means less regularization for fine-tuning. Training is then checked by plotting `query_model.history['elbo_train']`.

```python
query_model.train(
    max_epochs=200,
    plan_kwargs={
        "weight_decay": 0.0  # Less regularization for fine-tuning
    }
)

query_model.history['elbo_train'].plot()
```